A localization tool translates one app's strings into twelve languages, sending the same glossary with each job. All twelve jobs launch at the same instant, and none of them benefits from the shared glossary.

Claude prompt caching lets later requests resume from a stored prompt prefix, but an entry becomes available only after the first response starts. Requests sent simultaneously arrive before there is anything to read. The fix on the Claude Messages API is a change of order:

1. Put the glossary at the start of the prompt and mark its last block with `cache_control`, ahead of the language-specific text.
2. Send one language and wait for that first response.
3. Send the other eleven in parallel, within the entry's lifetime (5 minutes unless the 1-hour duration is set).

The glossary must also meet the model's minimum cacheable length, such as 512 tokens on Claude Opus 5.6.